Events, signals, issues, conversations, and memory are the Raindrop records a user can look up without switching away from their coding assistant. Such lookups run directly through an MCP server that brings the user's Raindrop org into the assistant. The server in question is the one published as Raindrop on the Claude marketplace, with the tagline "Monitor your Agent".